**Need a test fixture for a brand-new Safety Case**

*No real cases yet. What should my mock file look like?*

For Enterprise Frontier Safeguards (beta), a newly sent Safety Case (Anthropic's request to investigate a set of messages) has this shape:

```json
{
  "schema_version": 1,
  "id": "rvc_01Hq3Zt8KpWv5NcR2yLbXs7D",
  "status": { "type": "open" },
  "created_at": "2026-11-23T18:42:07Z",
  "updated_at": "2026-11-23T18:42:07Z",
  "workspace_id": "wrkspc_01AbCdEfGhJkLmNpQrStUvWx",
  "policy_categories": ["cyber"],
  "enforcement_action": null,
  "transcripts": [
    {
      "item_id": "msg_01XFDUDYJgAACzvnptvVoYEL",
      "object_key": "transcripts/flagged/4da8b33b-8235-3151-ffb5-1e5cc2230505/MESSAGE_SOURCE_PUBLIC_API_SAMPLING_CALL-msg_01XFDUDYJgAACzvnptvVoYEL.json"
    }
  ],
  "derived_data_object_keys": []
}
```

Keep `reason` out of `status` in this fixture, because only a closed file carries `status.reason`. It also helps to build a second fixture with an extra, unfamiliar key. A later `schema_version` can add fields, and your tests should confirm that the parser tolerates them.